# How to make a conditional update to an `anthropic_beta_bedrock_memory`

In the Anthropic Terraform provider, `anthropic_beta_bedrock_memory` is a text document stored at a path in a memory store. An update to it applies unconditionally unless the optional `precondition` attribute is set. These steps make an update depend on what the stored memory currently contains.

1. **Obtain the hash you expect.** Every memory has a read-only `content_sha256`: the SHA-256 digest of the UTF-8 bytes of its `content`, written as 64 lowercase hex characters. The usual choice is the value that an earlier read or list call returned. Fetching the text is unnecessary for this. A response that uses `view=basic` returns `content` as `null`, yet `content_sha256` and `content_size_bytes` (the size in UTF-8 bytes) are always set, whatever the `view`.

2. **Or compute it yourself.** Because the server applies no normalization to the content, hashing the same UTF-8 bytes locally gives the same digest. A local hash works both for checking whether your copy is stale and as the precondition value.

3. **Set the precondition.** The name appears at two levels. `precondition` requires a nested attribute called `content_sha256`, and inside it is an optional string, also called `content_sha256`, which holds the expected hash of the stored memory in 64 lowercase hexadecimal characters.

4. **Apply and read the result.** The update goes through only when the memory meets the condition. When the condition fails, the request fails with HTTP status 409.

To return to unconditional updates, omit `precondition`.